**Q: I'm a US lawyer new to English proceedings. The deposition-prep skill in Anthropic's litigation-legal plugin mentions "PD 57AC". When does it apply, and what does it require?**

According to the deposition-prep skill, PD 57AC applies when the user's jurisdiction includes England & Wales and the request is for a trial witness statement for the Business & Property Courts, or for any CPR-governed proceeding. The skill lists what such a statement must satisfy. It must be in the witness's own words, and it must not contain argument. It must identify the documents the witness used to refresh their memory. Finally, it must carry both the required confirmation of compliance and the legal representative's certificate.